**Scripting an EFS bucket attach**

To have Anthropic store a workspace's Sealed Safety Data in your own bucket from a script, update the workspace through the Admin API. This is customer-owned storage, part of the Enterprise Frontier Safeguards (EFS) beta. Success moves the bucket to the `active` status. The Python SDK call below also turns Anthropic Human Review off:

```python
client = anthropic.Anthropic()

client.beta.organization.workspaces.update(
    "wrkspc_01JwQvzr7rXLA5AGx3HKfFUJ",
    inference_data_privacy={
        "safeguards_storage": {
            "type": "external",
            "external_storage_id": "estrg_01SDCCSbTxrXDpWc1phhtcfK",
        },
        "human_review": {"type": "disabled"},
    },
    betas=["efs-2026-10-01"],
)
```

The endpoint is `POST /v1/organizations/workspaces/{workspace_id}`. What the Claude Console labels **Sealed Safety Data storage** is the `inference_data_privacy.safeguards_storage` field here, given type `external`.